**Q: I'm new here, and my company runs Claude Desktop as a third-party deployment. To bring over my claude.ai data, do I need to download the export zip myself first?**

A manual download is no longer the only route. Claude Desktop v1.32885.1, dated 2026-08-18, added an option for third-party (3P) deployments to sign in to claude.ai directly from the import wizard. The wizard then fetched your data export, with no manual zip download needed.

The wizard belongs to history import, the feature that brings earlier Claude data into the app. History import arrived in v1.28929.0 (2026-08-11) and was made available to users when the `claudeAiImport.enabled` setting is `true`.